The refusal check in a hand-written Python `send()` for message threads runs before any bookkeeping. A message thread is a beta of the Claude Messages API (`message-threads-2026-08-12`) that briefly stores a conversation on the server. When a reply has `stop_reason == "refusal"`, that thread is not continued:

```python
if reply.stop_reason == "refusal":
    previous_id = None
    return reply
history.extend(new_messages)
```

Returning early keeps the refused turn out of `history`, the app's own copy of the conversation. With `previous_id` (the saved response id) cleared, the next turn sends the full conversation, in a new thread if threading is still on.